A research-report generator asks Claude for a particular reasoning effort, and its author wonders what a backup model will use when a refused request moves over. On the Claude API with the `server-side-fallback-2026-07-01` beta, four settings share one rule: `output_config.effort`, `output_config.task_budget`, `thinking` and `speed`.

For each attempt named in the `fallbacks` list, the API looks first at the value on that model's entry. Without one, it takes the request's value, provided that the fallback model supports it. Otherwise the fallback model's default applies, and no error is raised.

The response won't show what was chosen, with `usage.speed` as the one exception. If the report generator depends on a specific effort from its backup, the author should write a value that the model supports directly on the entry, since that takes first priority.